To learn why a Ruby application's connection to the Claude API failed or timed out, look at the underlying exception. The Anthropic Ruby SDK keeps it in `cause` on `Anthropic::Errors::APIConnectionError` and on `APITimeoutError`, which subclasses it. Whether the problem is an unreachable API or a 4xx or 5xx error response, what gets raised is a subclass of `Anthropic::Errors::APIError`.